**Why GPU acceleration is off in the integrated terminal**

Finding this line in the settings of Cursor, Devin Desktop, or VS Code can be the result of setting up Claude Code:

```json
"terminal.integrated.gpuAcceleration": "off"
```

The value is there to stop garbled text from appearing in the integrated terminal. Switching it back to `"auto"` and then reloading the editor window undoes it. A second setting, `terminal.integrated.mouseWheelScrollSensitivity`, is adjusted at the same time so that fullscreen mode scrolls more smoothly. In these three editors, both updates are made by Claude Code's `/terminal-setup` command.